**How long did the agent work after a message was sent?**

The duration of a send request in a Claude Managed Agents session doesn't show how long the agent worked, since that work can continue after the API's server span for the request has ended. OpenTelemetry traces record the two separately: one span per Sessions API request, and one span per agent turn. Look beneath the request that kicked off the turn, where the turn is nested as a child span. That child is `anthropic.session.turn`.